Is a scheduled look at the bucket's reported health redundant once alerts are set up? The developer of a tree nursery's planting advisor thinks so and wants it removed.

Keep it. For customer-owned storage on the Claude API, `status.healthy` can show failures that organization webhooks (beta) miss:

| Case | Might be missed | `status.healthy` |
| --- | --- | --- |
| The bucket failed before you added the storage events to an endpoint | `external_storage.failed` | `false` |
| Buckets at several organizations, yours included, start failing on the same day | `external_storage.failed`, `external_storage.recovered` and the emails | Usually `false` |
| Your default workspace's encryption key fails, and it encrypts the endpoint's name, description or signing secret | Every event until the key works again | Up to date |

Read the field with `GET /v1/organizations/external_storage/{external_storage_id}`, the `anthropic-beta: efs-2026-10-01` header, and an Admin API key or `org:admin` token.